**`tool_result` for the bash tool: contents and next step**

A `tool_result` block is how an application using the Claude API bash tool (`bash_20250124`) reports what a command printed. The block holds stdout and stderr together, so normal output and error output reach Claude as one result. Two things can happen after it arrives. Claude may request another command, to be run in the same bash session, or it may respond with text. Each request and its result make up one round trip between Claude and the application.